**If I put `--yes` in my request, Claude won't wait for my "go" on the QuickDesign plan, right?**

Right. The QuickDesign skill normally has Claude show a plan summary before any paid generation, wait for "go", and only then proceed. This pause is the skill's Gate 1. The explicit wait may be skipped in just two situations. One is that your original request contained `--yes`, `proceed`, `auto`, `--no-confirm` or something similar. The other is that Claude Code is running in auto mode, where the plan is still printed before the generation call but doesn't block it. In normal, non-auto mode without one of those words, Claude holds off until you answer.